How much has our Claude API work used, and what have we spent on it? An administrator of a Claude Console organization answers by opening two addresses in the Claude Console. The address platform.claude.com/spending/cost leads to the Cost page, and platform.claude.com/spending/api-usage leads to the Usage page.